A climbing gym's chat assistant can check class times and membership prices through two functions. The developer wrote a loop that figures out which function Claude asked for, calls it and sends the answer back, and that loop breaks whenever she adds a function.

The Anthropic TypeScript SDK does this work in `client.beta.messages.toolRunner()`, a method in the SDK's beta namespace. A tool is a function that Claude can call, with its input described by a Zod schema or a JSON Schema. The runner passes the inputs that the model generates to the right tool and passes the result back to the model.

```typescript
const finalMessage = await client.beta.messages.toolRunner({
  model: "claude-opus-5-6",
  max_tokens: 1000,
  messages: [{ role: "user", content: "When is the next beginner class?" }],
  tools: [classTimesTool, pricesTool]
});

console.log(finalMessage.content);
```

`classTimesTool` and `pricesTool` are her own tool objects. Awaiting the call gives the final message, whose content is in `finalMessage.content`.